**Splitting token usage by day, hour or minute**

Daily, hourly and per-minute usage figures come from the same beta Claude API endpoint, Get Token Usage By Dimension (`GET /v1/organizations/analytics/usage`). Each bucket and dimension combination with usage gets its own row, whose `starting_at` and `ending_at` mark where the bucket begins and ends. The parameter that requests this is `time_bucket_width`, with the value `1d`, `1h` or `1m`. Using it makes the `ending_at` query parameter required, and the time bucket counts toward the page's `limit`.

```
GET /v1/organizations/analytics/usage?starting_at=2026-04-06T00:00:00Z&ending_at=2026-04-07T00:00:00Z&time_bucket_width=1h&limit=24
```